**The effect of `as const` on `parsed_output`**

In the TypeScript SDK for Claude, `as const` after a schema literal given to `jsonSchemaOutputFormat()` makes `response.parsed_output` from `client.messages.parse()` take a type that mirrors the schema, in a union with `null`. Imported or generated schemas yield `unknown` instead.

```typescript
jsonSchemaOutputFormat({
  type: "object",
  properties: {
    name: { type: "string" },
    email: { type: "string" },
    plan_interest: { type: "string" },
    demo_requested: { type: "boolean" }
  },
  required: ["name", "email", "plan_interest", "demo_requested"],
  additionalProperties: false
} as const);
// parsed_output:
// { name: string; email: string; plan_interest: string; demo_requested: boolean } | null
```